**Q: I've been writing agent skills and wondered whether they could be shared through MCP. Is there a group thinking about how those two fit together?**

There is, and its name is Skills Over MCP. This Model Context Protocol (MCP) working group focuses on how agent skills are discovered, distributed, and consumed through MCP, so it spans finding a skill, delivering it, and using it. The three leads are Ola Hungerford, Peter Alexander, and Sambhav Kothari. Its Discord channel is `#skills-over-mcp-wg`. Skills Over MCP is one of the active MCP working groups, which deliver concrete outcomes such as SEPs, extensions, and code.